**RFC 6962 hashing in the transparency log**

RFC 6962 defines the Merkle tree hashes used by the Access Transparency transparency log, a beta feature read through the Claude Compliance API. A leaf represents one event, and an interior node combines two child hashes:

```
leaf hash     = SHA-256(0x00 || entry)
interior hash = SHA-256(0x01 || left || right)
```

Here `||` means concatenation, and `entry` is the leaf's schema-version byte (such as `0x01` or `0x02`) followed by the UTF-8 bytes of the event's canonical JSON.